Diagnosing an unhealthy self-hosted Claude Managed Agents server on Docker Compose, a development-only stack, begins with the word that its readiness check returns. One answer names the culprit: look inside it for a check marked `failed`, for instance `database`, or `upstream` for a rejected Claude API key. That answer is `not_ready`. The other answer leaves two leads when it persists. Either the server is sending Claude API calls to its own address, or the reason is in the output of `docker compose logs -f cma-server`. That second answer is `degraded`.